**`status` versus `rating` on a Security posture control**

*A control in my Compliance API Security posture results says `failed_check_accepted_risk`, but its rating is `passed`. Is that a bug?*

That pairing is correct. `rating` is the control's result, and `status` is the reason behind it; the rating follows from the status. `failed_check_accepted_risk` means the automatic check fails while an accepted risk is in effect, and it rates as `passed`:

```json
"status": "failed_check_accepted_risk",
"rating": "passed"
```

Read `rating` for the outcome and `status` for the explanation. Those are two of nine fields on each `controls[]` entry. The other seven are `id`, `display_name`, `section`, `setting_name`, `current_value`, `desired_state` and `attestation`.